**Got a hook error from Helm while installing the MCP tunnel chart. I didn't write any hooks. What is it talking about?**

The hook belongs to the chart. When you install Anthropic's MCP tunnel chart for Claude Platform (research preview) with programmatic access, the setup component runs as a Helm pre-install hook Job. That component exchanges the cluster's projected ServiceAccount token through your Workload Identity Federation rule, fetches the tunnel token and registers a CA with Anthropic. A hook error from `helm install` means this Job failed, and the troubleshooting topic to look up is setup component authentication failures. One known cause of failed authentication is an audience mismatch: the chart defaults to `api.anthropic.com`, the Console's federation-rule form suggests `https://api.anthropic.com`, and the two must match byte for byte.